An event-page builder has a "surprise me" button. The developer used to get different looks by turning up `temperature`, and she wants that range of designs after moving to Claude Opus 4.8, whose cream-and-serif default style is persistent.

For anyone who relied on `temperature` for design variety, the approach to use is having Claude Opus 4.8 propose options before it builds. Doing so breaks the default, puts the user in control, and gives meaningfully different directions from run to run. The prompt can read:

```text
Before building, propose 4 distinct visual directions tailored to this brief (each as: bg hex / accent hex / typeface — one-line rationale). Ask the user to pick one, then implement only that direction.
```

In her product, the button would show the four proposals, and the organizer's pick goes back to the model for implementation.